# True or false: five claims about upgrading from Claude Sonnet 5.5 to Claude Sonnet 5.6

**1. "Adopting the new model gives us a second pool of rate limits."**
False. On the Claude API, Claude Sonnet 5.6 and Claude Sonnet 5.5 share rate limits, and custom limits are part of what they share.

**2. "Because limits are shared, all traffic can move at once."**
False. Claude Sonnet 5.6 has a ramp limit of its own, so heavy traffic should shift over gradually.

**3. "A Messages API request with no effort setting behaves as before."**
False. The default effort level is `medium` on Claude Sonnet 5.6, while Claude Sonnet 5.5, Claude Sonnet 5 and Claude Sonnet 4.6 defaulted to `high`. Specify `high` to remain there, or try several levels.

**4. "A conversation started on Claude Sonnet 5.5 keeps its reasoning after the upgrade."**
True. Thinking blocks, which hold the model's reasoning, carry over to Claude Sonnet 5.6 from Claude Sonnet 5.5 or earlier, Claude Opus 5.5 or earlier, and Claude Haiku 5.5 or earlier, and from no other models. The reverse is narrower: Claude Opus 5.6 is the only other model to which reasoning from Claude Sonnet 5.6 carries over. Should the conversation return to Claude Sonnet 5.6, it reads its own blocks again.

**5. "Deleting an entry from `tools` is the way to retire a tool mid-conversation."**
False. On Claude Sonnet 5.6, that deletion counts as an edit to earlier turns, and such edits return errors by default. Even in cases with no error, Claude Sonnet 5.6 might go on calling the missing tool. Use a `tool_removal` block, which is in beta.